**Q: My streaming curl test against our LLM gateway paused, then printed the entire reply in one go. The content was correct, so is it fine for Claude Code?**

No, that pattern is a failed test. When you send a request with `"stream": true` to the gateway's `/v1/messages` path, the `data:` lines should show up incrementally. A pause followed by the whole response at once means that the gateway is buffering: holding the full response before it passes anything along. Buffering stalls Claude Code.

Configure the gateway to pass server-sent events through as they arrive, including keep-alive pings. Then run the test again from a developer machine and watch for the lines to appear progressively.